`rewindFiles()` in the Claude Agent SDK for TypeScript received a change and a fix in version 0.3.331. The change: it refuses to run when managed settings turn file checkpointing off. The fix: it no longer deletes files after a restore has failed. The managed value that causes the refusal is this one:

```ts
fileCheckpointingEnabled: false
```